The commerce-prompt-caching skill in anthropics/commerce-agents gives the reason per-request bytes stay out of the static system block and the tool list. Placed in either, they would break the system or tool cache span on every request, and they would invalidate the thinking blocks the model signed over the conversation. Sent as a message instead, they leave the conversation append-only, so each turn reads the entire prior conversation from cache, including earlier context messages. On a model before 5.5, the reference agents use a second system block for this text.